**Shared or separate? What a parent organization can reuse across child log verifications**

When Access Transparency is enabled, Anthropic keeps a transparency log for each organization: an append-only, signed record of Access Transparency events, served through the Compliance API. The log is in beta. A parent organization that verifies its children's logs can reuse one credential, but whatever identifies or tracks a log stays separate.

| Item | Across children | Reason |
|---|---|---|
| Parent-organization key | Shared | It reads any enrolled child's log |
| `organization_id` value | Separate | It selects which child's log a request reads |
| Log | Separate | There is one log for each organization |
| Origin | Separate | It has the form `axt.anthropic.com/<organization UUID>` |
| Verification run | Separate | Each child is verified independently |
| State | Separate | It records what was verified for one log |

**Why the key is shared.** A parent does not need a credential for every child. The single parent-organization key covers all enrolled children, and `organization_id` directs it to one of them at a time.

**Why the rest is not.** The origin is the fixed string that names a log, and it never changes for the life of the organization. Sibling organizations have different logs and therefore different origins. State built while verifying one origin does not describe another. The verifier `axt-verify` enforces this: a state file that belongs to another origin ends the run with exit status `2`, a usage or configuration error.

A job that covers six enrolled children consequently holds one key and performs six verifications, each with its own `organization_id`, origin, and state.